Each night a podcast hosting service writes a transcript to disk as a text file. A PHP developer wants to hand that transcript to Claude as a stored file that a request can point to.

The Claude Files API fits: it accepts an upload and returns a file object with an ID. In the Anthropic PHP SDK (0.43.0 or later, no beta header), the developer imports `Anthropic\Core\FileParam`, the class that wraps upload content. He opens the transcript with `fopen()`, wraps the handle in `FileParam::fromResource()` along with a content type, and passes the result as `file:`.

```php
use Anthropic\Core\FileParam;

$file = $client->files->upload(
    file: FileParam::fromResource(fopen('upload_me.txt', 'r'), contentType: 'text/plain'),
);
```

Here `upload_me.txt` stands for the transcript's path. Afterwards `$file->id` identifies the transcript, and a message to Claude can reference it.